# Decision guide: Chrome always on or on demand in Claude Code

Claude Code can reach your browser through the Claude in Chrome extension in two ways. It can connect automatically through the **Enabled by default** setting, or you can connect it only for the sessions that need it. The trade is convenience against context, because leaving Chrome on keeps the browser tools and their instructions loaded, and that raises context usage.

| Your situation | What to do |
|---|---|
| Most sessions involve the browser | Turn **Enabled by default** on |
| The setting is on, but this CLI session has no browser work | Start it with `claude --no-chrome` |
| Context consumption has gone up since you enabled it | Turn the setting off and connect when needed |
| The setting is off and a CLI task needs the browser | Start with `claude --chrome` |
| The setting is off and a VS Code task needs the browser | Type `@browser` in the prompt box |

**Changing the setting.** `/chrome` is the entry point in both places. The CLI shows an option that turns Chrome on by default, while the VS Code extension shows an **Enabled by default** switch after you type `/chrome` in its prompt box. Only one value exists, so you can't have it on for VS Code and off for the CLI.

**Choosing between the two ways of opting out.** `--no-chrome` affects the one CLI session that it launches, and the stored setting remains on for the next session. Turning the setting off is the lasting fix, and it suits people who use the browser only now and then.

Both choices assume a direct Anthropic plan (Pro, Max, Ultra, Team, or Enterprise) and a `/login` sign-in. API key authentication and WSL aren't supported.